A client that submits batches to the Claude API has two kinds of failure to handle. The first kind is the set of general HTTP errors shared by all API methods, which batch creation can return like any other call. The second kind is specific to creating a Message Batch with `POST /v1/messages/batches`. To tell which specific error occurred, such as `linked_billing_required`, the client parses the response body and reads the value at `error.details.error_code`.